During a product launch, a kitchenware brand's operations lead removes a noisy add-on and swaps in a new one. Claude's ongoing work in the launch channel shows no sign of the new one, and the old one still seems active.

This timing is expected with the Claude Tag API, a beta for Claude Enterprise organizations only. Update Bundle Plugins changes the plugin list of a Bundle, the instructions and access attached to a Slack channel or workspace. Sessions that start after the update use the new list. A session that keeps running doesn't gain an added plugin, and it might keep a removed one.

To confirm that the change was stored, read the list with Get Bundle Plugins. To try the new plugin, use a session that started after the update, and don't assume the removal has reached one already running.